A developer's meeting-notes tool measures each transcript's length in tokens before deciding whether to send it to Claude. She assumes that measuring is a harmless read, so she gives the measuring step read-only access. Every call comes back as HTTP 403.

On Claude Models on Google Cloud (Anthropic managed), token counting isn't among the read-only `get` and `list` permissions. It has its own IAM permission, distinct from the one for sending a message:

| Route | Permission |
| --- | --- |
| `POST /v1/messages` | `messages.create` |
| `POST /v1/messages/count_tokens` | `messages.countTokens` |

Of the three predefined roles, only `roles/claude.admin` and `roles/claude.user` hold these two permissions. The read-only role, `roles/claude.viewer`, has neither. Granting `roles/claude.user` on the Google Cloud project gives her tool both permissions, so it can count the tokens first and then send the message.